One of Fatima's most dependable wholesale customers paid her bakery through Stripe on Friday, but QuickBooks still shows the invoice open on Monday. She doesn't want that customer to get a payment reminder.

The invoice-chase skill in Anthropic's Small Business plugin calls this exact scenario its single most damaging failure, because it is embarrassing, looks careless, and lands on the customers who pay reliably. Its safeguard is the paid-in-the-last-14-days check, which runs across every connected payment processor, not just PayPal. The skill tells Claude to check PayPal, Stripe, Square and Shopify settlements before drafting anything. If any of them shows a recent payment, Claude is to flag the invoice as "possibly paid — verify" rather than draft a reminder. Fatima's customer gets the flag and no draft.